**`PLAIN` and `LOGIN` as the cure for a mail sign-in error**

`PLAIN` and `LOGIN` are the two mail sign-in forms to turn on when a self-hosted Claude Managed Agents server reports `the server offers no sign-in form this sender can use`. Enabling one of them is enough. That switch is on the mail server, so its configuration is where the work happens. The message is visible in the Managed Agents server log and through the `check-mail` command. Restart the Managed Agents server once the fix is in.